**When Cloud Run says `invoker_iam_disabled is not currently available`**

Claude apps gateway needs Cloud Run to admit unauthenticated requests, and the first choice for that is `--no-invoker-iam-check`. Should the deploy fail with `invoker_iam_disabled is not currently available`, switch to `--allow-unauthenticated` while leaving `--ingress` in place to restrict access to the corporate network. That flag relies on an `allUsers` grant, which Domain Restricted Sharing via `constraints/iam.allowedPolicyMemberDomains` may refuse. The remaining option is then GKE, where exposure happens at the network layer without such a binding. The original error traces back to `constraints/run.managed.requireInvokerIam`.